**I passed `--mocks off` so my Claude Code plugin eval would hit the real GitHub MCP server, but Claude still can't use its tools. What am I missing?**

Starting the server is only half of it. `claude plugin eval` needs both steps. First start real servers, with `--allow-real-servers` for only those lacking mock files, or `--mocks off` for all of them. Then grant their tools by name, in the form `mcp__plugin_<plugin>_<server>__<tool>`:

```bash
claude plugin eval . --mocks off --allow-tools "mcp__plugin_my-plugin_github__*"
```

Here `my-plugin` is the plugin and `github` is the server. With either flag, the real server processes run as you, outside the run's sandbox.